"Scanning bank lines for duplicates in a Xero ledger" is one of the mistakes listed in the gotchas reference of the month-end-prep skill, part of Anthropic's small-business plugin. The entry explains that a bill entered twice in Xero sits as two unpaid documents and produces no bank line until one of them is paid. A scan on the bank side therefore reports the ledger clean while the duplicate waits to be paid twice.